Helen, finance lead at a regional grocery chain, needs a monthly business report and is authorized to use several data services that could supply it. They differ in what they expose, how current the figures are and how many requests they allow. She wants to compare them side by side before choosing.

The `api-connector-selection` skill handles this comparison. It comes with API Connections - Automations.app, the Claude marketplace plugin made by Automations.app. As the listing puts it, the skill compares authorized APIs for a business reporting use case and builds a connector decision matrix, a structured comparison of the options against set criteria. The matrix covers five criteria: access, resources, freshness, quotas and data-sharing rights. Freshness speaks to Helen's question about current figures, and quotas to her question about request limits. The skill becomes available by installing the plugin through "Add to Claude" on its marketplace page.